October 1 usage figures for a Claude Enterprise organization may keep moving until around November 7. Late-arriving events and reconciliation can alter any value up to roughly 7 days past the close of the calendar month in which the usage happened. Fresh data typically lands on a 4-hour cycle. These timings describe the legacy per-user token endpoint `GET /v1/organizations/analytics/user_usage_report`, which requires the `read:analytics` scope.